After Anthropic approves your Enterprise Frontier Safeguards (beta) application, visit https://platform.claude.com/data-controls/retention in the Console if you changed a workspace's retention while waiting. Organizations on Legacy zero data retention that hold no data retention exemption yet can reach Covered Models (Claude models requiring data retention) only by letting data be retained, and one workspace setting allows that by having Anthropic retain prompts and responses. It stays active past approval until you change it on that Data retention page. The setting is 30-day retention.